A two-person marketing team at a regional furniture retailer has a folder of written creative briefs for the autumn season and nobody free to turn them into finished material. They want a tool that takes a brief as its starting point and returns things they can publish.

Higgsfield AI is one product described for this kind of work. It appears on the Claude Marketplace with the label "Powered by Claude" and is described there as an AI creative production platform for marketing teams, agencies, and filmmakers. Its stated job is to turn creative briefs into videos, images, and ads for creators and marketing teams. The retailer's team falls within that audience, and their briefs are the input that the listing names. An agency handling the same account, or a filmmaker hired for it, would be among the intended users too.